**Q: My old admin scripts use an Anthropic Admin API key to list workspaces and fetch both legacy reports. What survives on Claude Models on Google Cloud (Anthropic managed)?**

Little survives unchanged. Admin API keys don't work on that platform, and most Admin API endpoints aren't offered. Workspace management moves to the Claude Console. For reporting, the legacy usage report `GET /v1/organizations/usage_report/messages` is available, but the legacy cost report `GET /v1/organizations/cost_report` is not. The beta usage and cost analytics endpoints, `GET /v1/organizations/analytics/usage` and `GET /v1/organizations/analytics/cost`, are both offered, so rewrite the cost script against the second one. All of these reporting calls go through the organization-level base URL with Google Cloud credentials in place of the admin key.